Two quiet incidents turn up in a postmortem at a bike-courier dispatch company. In March, bucket writes broke at noon and resumed by evening with no alert. In May, the team subscribed to alerts for a bucket that was already broken and heard nothing.

Both are known gaps in the customer-owned storage events that organization webhooks (beta, Claude API) deliver. Only Anthropic's daily check starts those events.

If writes fail and work again between two checks, an endpoint might miss both `external_storage.failed` and `external_storage.recovered`, and the bucket's `status.healthy` field stays unchanged. Watching objects arrive in the bucket covers that gap.

If the bucket failed before the events were added to an endpoint, `external_storage.failed` might be missed while `status.healthy` is `false`. Fetching the bucket with `GET /v1/organizations/external_storage/{external_storage_id}` and the `anthropic-beta: efs-2026-10-01` header right after subscribing reveals that state.